**SSE is the standard MCP transport, right? I was going to tell our vendor that's what Claude Managed Agents expects.**

That advice is out of date. MCP's SSE transport is deprecated, and the transport an MCP server should support for Claude Managed Agents (beta) is streamable HTTP. Ask your vendor for that.

If the vendor's server turns out to speak only SSE, the integration isn't blocked. Managed Agents falls back automatically for servers that support nothing except SSE, so such a server still works. In short:

- Streamable HTTP: what the server should support.
- SSE only: deprecated, yet usable thanks to the automatic fallback.

Managed Agents connects either to a remote server that exposes an HTTP endpoint or to a private server through MCP tunnels.